**Do I have to write a summarization prompt myself, or is leaving `instructions` empty a reasonable start?**

Leaving it unset works. When the `compact_20260112` edit (beta threshold compaction in the Claude Messages API) has no `instructions`, Claude receives a default summarization prompt. The wording differs by model, yet every default asks for a summary inside `<summary></summary>` tags with the information needed to continue the task in a future context window.

One of the defaults tells Claude that the raw history "may not be accessible and will be replaced with this summary," and asks it to write down "the state, next steps, learnings etc." If you later set `instructions`, your text replaces the default completely.